An IT administrator at a furniture maker has created model deployments in Azure under names of his own choosing. A developer now asks how the merchant agent from Anthropic's commerce-agents repository, on its Agent SDK runtime, will find them and sign in.

For Microsoft Foundry, the environment needs `CLAUDE_CODE_USE_FOUNDRY=1` plus either `ANTHROPIC_FOUNDRY_RESOURCE` or `ANTHROPIC_FOUNDRY_BASE_URL`. Sign-in uses `ANTHROPIC_FOUNDRY_API_KEY`, or Entra ID through the Azure default chain. On this platform the model ids are deployment names, so the administrator's names are what the agent uses. Two optional variables, `ANTHROPIC_DEFAULT_SONNET_MODEL` and `ANTHROPIC_DEFAULT_OPUS_MODEL`, pin the deployment names that the Claude Code CLI uses for its Sonnet and Opus calls.

```python
options, toolset = make_options()
options.env.update({
    "CLAUDE_CODE_USE_FOUNDRY": "1",
    "ANTHROPIC_FOUNDRY_RESOURCE": "your-resource",
    "ANTHROPIC_FOUNDRY_API_KEY": "your-azure-key",
})
```